**A conversation about unattended work and Claude Managed Agents**

"My worry is control," said Dana. "If Claude works on a data cleanup for three hours, how do I step in?"

Ravi asked which product she meant. Anthropic has two, he explained. The Messages API is direct model prompting, suited to custom agent loops and fine-grained control. Claude Managed Agents, in beta, is a ready-made, configurable harness on managed infrastructure, and long-running or asynchronous work is what it is best for.

"The second one. Three hours isn't too long?"

"It's meant for tasks lasting minutes or hours with multiple tool calls," Ravi said. "The work happens in a session, a running instance of your agent."

"And once it starts, I just wait?"

"No. Your application and the agent exchange messages called events. Send another user event mid-run and it guides the agent as it works. If you want a different direction altogether, interrupt it."

Dana wanted to know what happened if she walked away and returned with a follow-up. Ravi told her that sessions are stateful: the filesystem and the conversation history persist across multiple interactions, so the cleaned files would still be there.

"What if nobody was watching while it ran?"

"The Managed Agents service holds the event history for the session. Your application can fetch all of it afterward."

"So when would you send me to the Messages API?"

"When you want to write the loop yourself and control it closely," Ravi said.